Ingrid manages a Windows app for remote sales demos, and her backlog lists saving sessions, showing captions, warning about poor connections and building a finished interface. Before estimating the work, she asks whether example code exists for each item.

The samples guide in the Zoom plugin for Claude names a Zoom Video SDK Windows sample for every one. VSDK_CloudRecording starts and stops Zoom cloud recording. VSDK_TranscriptionAndTranslation shows live transcription with real-time captions. VSDK_ServiceQuality provides network statistics for quality monitoring. VSDK_DuilibDemo2 is the full UI demo, a complete GUI application.

One more sample, VSDK_RTMSDemo, shows RTMS integration, which the guide describes as real-time messaging. Ingrid's engineers can find these five in Zoom's official repository, https://github.com/zoom/videosdk-windows-rawdata-sample, next to VSDK_SkeletonDemo, the guide's recommended starting point.